During a Slack cleanup, an events coordinator deleted `#venue-bookings` and recreated it under the same name. Since then Claude can't sign in to AWS from that channel, and Olu, the admin, hasn't touched anything in IAM.

The cause is the agent ID. In Claude Tag, an agent is Claude's identity in one Slack channel, and its ID ends the subject of each identity token. Agent IDs change when a channel is deleted and recreated. Olu's trust policy pins the AWS role to exact subjects with `StringEquals` on `identity.anthropic.com/agents:sub`, so it still lists the old one.

He copies the new channel's subject from its **Advanced** tab, checks that it starts with his **Subject prefix**, and updates the policy. A channel's agent ID can also change when the channel is shared with another workspace in the Enterprise Grid or stops being shared, and the policy needs updating then too.